**How to run validate-plugins on your own machine**

The validate-plugins action from anthropics/claude-plugins-community provides CI validation for Claude plugin marketplace repositories, and its scripts can also be run locally with bash.

First export five environment variables and create the directory that `VALIDATE_TMP` names:

```bash
export ACTION_PATH=.github/actions/validate-plugins
export VALIDATE_TMP=/tmp/validate-plugins
export BASE_REF=origin/main
export MARKETPLACE_PATH=.claude-plugin/marketplace.json
export ALLOWED_HOSTS="github.com gitlab.com bitbucket.org"
mkdir -p "$VALIDATE_TMP"
```

The three hosts in `ALLOWED_HOSTS` are the same as the default of the action's `allowed-hosts` input. That input feeds the SSRF guard, which checks a URL's host against the list before any clone takes place and always rejects a bare IP address.

Then run the seven scripts under `$ACTION_PATH/scripts/` in this order:

```bash
bash $ACTION_PATH/scripts/00-detect-changes.sh
bash $ACTION_PATH/scripts/11-validate-invariants.sh
bash $ACTION_PATH/scripts/20-validate-cli-marketplace.sh
bash $ACTION_PATH/scripts/30-validate-cli-external.sh
bash $ACTION_PATH/scripts/40-validate-cli-local.sh
bash $ACTION_PATH/scripts/41-validate-aux-files.sh
bash $ACTION_PATH/scripts/90-report.sh
```

The numbers in the middle five file names match the action's step numbers. Step 11 applies the invariants, which are the action's static security and policy rules. Step 20 runs `claude plugin validate` on the marketplace file as the canonical schema check. Step 30 clones external plugins at their pinned SHAs, step 40 validates each changed in-repo plugin folder, and step 41 JSON-parses `.mcp.json`, `.lsp.json` and `hooks/hooks.json`. The sequence opens with `00-detect-changes.sh` and closes with `90-report.sh`. Steps 11 and 20 always run on the full marketplace file, while steps 30, 40 and 41 are diff-gated.